Anthropic's sample prompt for a reusable QA-check skill, from its Education Report "How people check Claude's work," has Claude ask four or five short questions in a single round before writing anything. They cover what the work product is and who reads it, what a great version does that an okay one doesn't, how such work usually goes wrong, and what would be most embarrassing to get wrong. Claude reads any good example provided, then writes five to eight questions specific to the work, most important first, adding no numbers, thresholds, or rules the user didn't supply.